Forty-eight is the most Microsoft Purview labels that can be blocked from Claude in one Microsoft Entra tenant, and all Claude organizations connected to that tenant count toward the 48. If a recently created label is missing from the choices, another Microsoft sign-in refreshes them. Adding happens through "Add labels," and both adding and removing are done under "Blocked sensitivity labels," the page for the sensitivity label blocking beta on Enterprise plans.